A developer at a trading firm is cataloguing which Claude tools his colleagues have for trades, digital assets and stock borrowing at Clear Street, and he needs the names spelled exactly.

Besides its account, entity and margin tools, the Clear Street Studio connector for Claude lists these, all prefixed `studio-public-api.`:

```
studio-public-api.get_position
studio-public-api.get_order
studio-public-api.get_digital_asset_order
studio-public-api.get_digital_asset_trade
studio-public-api.get_event_contract_order
studio-public-api.get_event_contract_trade
studio-public-api.get_event_contract_cash_balance
studio-public-api.get_inventory
studio-public-api.get_locate_order
studio-public-api.get_election
studio-public-api.get_election_withdrawal
```

All eleven begin with `get_`. The connector's marketplace listing says users can look up positions, orders and executions, including event contracts and digital asset orders, and can check locate orders and available inventory for securities lending. It also says the connector is read-only and that Clear Street's own services check every request against the user's entitlements.